Disputed refusals are a behavior of Claude Opus 5.6 that can appear after a safety classifier declines a request. If the application tells the model about the refusal and carries on with the conversation, Claude Opus 5.6 might say that the refusal looks mistaken. Anthropic provides suggested wording for describing a refusal, and using it reduces such remarks.